**Model check, then prefix check**

The model check and the prefix check run in a fixed sequence whenever the Claude API receives a replayed `thinking` block. The model check goes first and asks whether the current model reads blocks from the model that produced this one. The prefix check comes second and asks whether the conversation ahead of the block is unchanged. A block that fails the first test, such as a Claude Fable 5.1 block sent to an older model that cannot read it, never reaches the second, so it is not judged for history edits.